**Cancellation and event details inside an Agent SDK hook**

Handling cancellation in a TypeScript Claude Agent SDK hook relies on an `AbortSignal`, delivered as `signal` on the last parameter. Python callbacks get that parameter as well, but there it is only reserved for future use. Event details arrive first, as a typed object; for `PreToolUse` it includes the tool's name and its input. Between the two sits the ID of the tool use.

```typescript
const myHook: HookCallback = async (input, toolUseID, { signal }) => {
  return {};
};
```

In order, the three arguments every hook callback receives are input data, tool use ID and context.